**Two questions from a cautious product manager**

A team behind a sports-league fixture assistant wants to cite Anthropic's September 24, 2026, results for Claude Sonnet 5.5. Their product manager asks whether those runs used the released model and whether another model quietly handled some of the work.

The "Optimizing for cost and intelligence" guide answers both. The runs used a pre-release build of Claude Sonnet 5.5. No attempt in them was answered by a fallback model, meaning a different model responding in its place, so the recorded answers all came from that build.

The team's citation should carry both details: pre-release build, no fallback answers. Since those measurements predate the release, and public benchmark tasks might have been seen in training, the team also runs its own fixture questions against Claude Sonnet 5.5 before relying on the figures.